# Review checklist for an srt-proxy decider

These checks apply to code that implements a decider, the process that issues verdicts to `srt-proxy` (the standalone HTTP proxy of Anthropic Sandbox Runtime) under protocol version 1.

**Path rules**

- [ ] Prefix matching refuses dot segments, both `..` and `%2e%2e`. The proxy passes `path` and `query` as the client spelled them, resolving neither dot segments nor percent escapes. `/public/../admin` starts with `/public/`, and the upstream may resolve it.
- [ ] Exact matching is understood to refuse unusual spellings of an allowed path.
- [ ] A missing `query` is handled, since the field is omitted when there is none.

**Transport**

- [ ] A missing `sni` (the client's TLS server name) is not read as plain HTTP. The field is sent only inside a terminated tunnel whose client supplied a name, so a TLS client connecting by IP address, for example, produces a frame without it. No scheme field exists, and only `port` separates the cases.

**Serialization**

- [ ] Empty optional fields are dropped. Sending `false`, `""`, `{}` or `[]` for one breaks the protocol.
- [ ] Output has no `null`, no duplicate key and no field foreign to the message.
- [ ] Each frame is a single JSON object in valid UTF-8, free of lone surrogates.
- [ ] Header names are lower-case tokens.
- [ ] Header values and reasons contain no control character other than tab, and C1 controls count as control characters.

**Credentials**

- [ ] `cred` (the class) and `credential` (the value) appear both or neither.
- [ ] The value is 1–8 KiB of printable ASCII without spaces, and it is meant for that one request.
- [ ] The logic expects the client's own `authorization`, `proxy-authorization`, `cookie` and `x-api-key` headers, however spelled, to be removed first.